**Only when @-mentioned** is the claude.ai label for the `mention_only` reply mode in the Claude Tag API (beta, Claude Enterprise organizations only). A Slack channel that stores this mode gets a reply from Claude when a person @-mentions it. An Update Slack Channel request stores the mode with this body:

```json
{"settings": {"reply_mode": {"type": "mention_only"}}}
```

Two cases fall outside the rule. Claude can reply without a mention in a thread that it's already part of, and in a code channel (one started from another channel) it also answers a person's messages unmentioned.